**Q: How can I see what my Managed Agent actually decided to remember?**

List the contents of its memory store, the persistent store that a Claude Managed Agents agent reads and writes across sessions. Anthropic's "Agents that remember" workshop uses two commands of the `ant` CLI for this debugging step, with `$MEM` holding the store's ID:

```bash
ant beta:memory-stores:memories list --memory-store-id "$MEM"
ant beta:memory-stores:memory-versions list --memory-store-id "$MEM"
```

The first command lists the files or entries that the agent wrote to the store. The second lists their full edit history. Together the two listings show what the agent chose to remember and how it organized that information.